The Task 3 valuation workflow of the initiating-coverage skill in anthropics/financial-services applies peer multiples to the target's NTM (next twelve months) EBITDA, taken from the financial model. That figure is multiplied by the peer median NTM EV/EBITDA multiple to give an implied enterprise value (EV). The 25th percentile multiple produces the conservative value and the 75th percentile the optimistic one, and the two bound the comps valuation range. The workflow's made-up example shows the median case:

```
Peer Median EV/EBITDA (NTM) = 13.8x
Implied EV = $550M × 13.8x = $7,590M
```